`setup init`, the initialization command for MCP tunnels on Claude Platform (research preview), authenticates through Workload Identity Federation (WIF). It reads these environment variables:

- `ANTHROPIC_FEDERATION_RULE_ID`
- `ANTHROPIC_ORGANIZATION_ID`
- `ANTHROPIC_WORKSPACE_ID`, which is optional
- `ANTHROPIC_IDENTITY_TOKEN_FILE` or `ANTHROPIC_IDENTITY_TOKEN`

Exactly one of the two identity token variables must be supplied, not both.